Three connectors feed the sprint retro and on-call handoff workflow in Claude Cowork. The Linear connector reads the closed cycle: what was planned, what shipped, and what carried over and why. The Slack connector pulls the team and on-call channels for context that tickets don't capture, such as why an item slipped or what happened with a 2am page. The PagerDuty connector is optional, and it lists every page in the rotation so that toil is counted, not estimated.